# Decision Guide: Choosing a Plugin Hook

Plugin hooks are declared as JSON in `hooks/hooks.json`. The component schemas of the create-cowork-plugin skill, found in Anthropic's anthropics/knowledge-work-plugins repository, describe two choices an author makes: the event that fires the hook, and the hook's type.

## First, pick the moment

| If the hook should run... | Use |
| --- | --- |
| before a tool call executes | `PreToolUse` |
| after a tool call completes | `PostToolUse` |
| when Claude finishes a response | `Stop` |
| when a subagent finishes | `SubagentStop` |
| when a session begins | `SessionStart` |
| when a session ends | `SessionEnd` |
| when the user sends a message | `UserPromptSubmit` |
| before context compaction | `PreCompact` |
| when a notification fires | `Notification` |

## Then, pick the type

When the logic is complex, the schemas recommend a prompt-based hook, which states the check as a written prompt:

```json
{
  "type": "prompt",
  "prompt": "Evaluate whether this file write follows project conventions: $TOOL_INPUT",
  "timeout": 30
}
```

Check the event before choosing this type. The supported events for prompt-based hooks are four of the nine: Stop, SubagentStop, UserPromptSubmit and PreToolUse.

When the check is deterministic, use a command-based hook, which runs a shell command:

```json
{
  "type": "command",
  "command": "bash ${CLAUDE_PLUGIN_ROOT}/hooks/scripts/validate.sh",
  "timeout": 60
}
```

Here `${CLAUDE_PLUGIN_ROOT}` stands for the plugin directory, so the command runs a validation script kept under the plugin's `hooks/scripts/` folder. Both types share the same outline of a `type` field, a field holding the prompt or command, and a `timeout`.